**How do I see caching, batching and web search in money terms for our Claude API organization? Token counts don't persuade finance.**

Query `GET /v1/organizations/analytics/cost` in the Usage and Cost Analytics API and choose a grouping for each question. With `group_by[]=token_type`, you see the cache split in dollars. Adding `service_tier` as a grouping shows which traffic already batches, although Claude Enterprise organizations can't split by service tier. With `group_by[]=cost_type`, the charges `web_search`, `code_execution` and `session_usage` each arrive as their own rows. Before you send finance the numbers, convert them, since the `amount` field is reported in cents.